**The Advantage Solutions Claude pilot and its champions**

Advantage Solutions validated Claude through an executive-led pilot of 150 people before scaling to thousands of users across the company. The retail services provider also activated more than 50 business unit champions, employees who build Claude solutions for their own functions. According to Anthropic's case study, those functions include finance and retail merchandising, among others.